**Our users keep switching to their inbox to copy login codes. Can Claude fetch those for them in Claude Desktop on 3P?**

Yes, from version 20.10192.0 of Claude Desktop on third-party (3P), if an admin allows it. Claude then looks for the one-time code in the user's connected apps, email for example, and offers it on the secure sign-in form that appears in tasks. Set this key next to the one that enables the built-in browser:

```json
{
  "builtinBrowserEnabled": true,
  "builtinBrowserSignInCodesEnabled": true
}
```

Update devices before you set it, since older versions don't recognize the key. Organizations on the Enterprise Admin Console use a switch there and don't set the key. Any code that Claude finds becomes part of the conversation, so it is sent to your inference provider and remains in the conversation's history on the device.